**Memo to a budget owner: why last quarter's Claude Haiku numbers need redoing**

Our forecast for the classification service rests on token counts taken while it ran on Claude Haiku 4.5. A token is the unit in which the Claude API measures text, and a tokenizer is the part of a model that cuts text into those units. Claude Haiku 5.5 has a different tokenizer from Claude Haiku 4.5: the newer one that Claude 4.7 and later models use.

For us, this means a prompt that nobody has edited will register as approximately 30 percent more tokens once it is sent to Claude Haiku 5.5. If a prompt measured 2,000 tokens before, about 2,600 is a reasonable first guess. Please treat that figure as provisional. The real increase depends on what the text contains, so our short labeling prompts and our long document prompts may grow by different amounts.

Engineering has three tasks before the forecast can be trusted again:

1. Recount each prompt against Claude Haiku 5.5 and discard the Claude Haiku 4.5 measurements.
2. Revisit every `max_tokens` value, the request setting that limits output. The existing values remain valid, but thinking tokens also count toward them on Claude Haiku 5.5.
3. Rebuild the cost estimate from the new counts.

No budget line is needed for reformatting on account of the tokenizer. The shape of a request and the shape of a response don't depend on how text is tokenized. What moves is every quantity that we measure or budget in tokens. Claude Haiku 5.5 does have separate breaking changes, such as returning an error for assistant message prefill, and those are scoped as their own work.